The Add Federation Rule Workspace endpoint of the Claude API (beta), which enables a federation rule for a workspace, requires an OAuth access token with the `org:admin` scope. There are two ways to get such a token. One is to log in with this command:

```bash
ant auth login --scope org:admin
```

The other is to obtain it from a workload identity federation rule. Admin API keys are not accepted by `POST /v1/organizations/federation_rules/{federation_rule_id}/workspaces`.